STARTTLS is the only way that a self-hosted Claude Managed Agents server connects to an SMTP server, and one port number is refused at startup because of it. An operator who enters `465` as the SMTP port gets a server that doesn't start at all, rather than one that runs and merely fails to send alerts. If startup breaks after an email change, look for `465` in `mail.port`, or in its environment variable `CMA_MAIL__PORT`, and use a port where the SMTP server offers STARTTLS.